The architect of a sports commentary platform is sketching three Python components. A one-off script calls Claude and waits, a busy service handles many matches at once, and a live ticker shows words as they are produced. She also has not settled which cloud will serve Claude, and she fears maintaining several client libraries.

The Anthropic Python SDK covers this whole plan. It is the client library for reaching the Claude API from Python applications, with synchronous calls for the script, asynchronous calls for the service and streaming for the ticker.

It also integrates with five cloud platforms:

- Amazon Bedrock
- Claude Platform on AWS
- Claude Models on Google Cloud (Anthropic managed)
- Claude Models on Google Cloud (Google managed)
- Microsoft Foundry

She starts with `pip install anthropic` on Python 3.10 or later. Foundry support is in that base package, and the other four platforms are added through pip extras.